**Do I need duplicate protection on a slow tool with side effects?**

*Design review question. Our tool writes rows into a reporting table over several minutes. We answer with `status: "running"` and deliver the outcome afterwards. Can we assume one call per task?*

Don't assume it. With async tools on the Claude Messages API, Claude in rare cases calls the same tool again instead of using the late result, meaning the `tool_result` you send later for the original call.

If a second run would change something or cost money, as your table writes would, make a repeat call safe. When the repeat arrives, check whether that work already exists. Return the job that's already running, or its stored result if it has finished, and don't start the work again.